Skills in Claude Code remove the need to paste the same guidance into every prompt. With a skill, you write the guidance down one time, in a place that Claude Code reads automatically when a request matches. From then on the guidance is applied consistently every time, and you no longer have to repeat it yourself.